**Got a prompt I can paste into Claude Cowork for a pipeline review?**

Claude Academy's sample prompt is this:

```
Score each open opp in this week's pipeline on stage hygiene, whether there's a real next step, and how long it's sat in stage. Flag the at-risk deals and say why in one line each, then write the manager-ready review doc for our Monday pipeline meeting.
```

Run it in Claude Cowork with a working folder selected that contains this week's pipeline export, last week's review doc and your stage definitions. The prompt names three scoring criteria, limits each at-risk explanation to a single line, and asks for the written review along with the scores. It works whether or not you have the Sales plugin.